Anthropic support is the contact for Claude Platform developers who encounter any issues while migrating from a previous Claude version to a newer model, such as Claude Opus 5.6. It sits alongside three references that developers can read on their own: the API overview for detailed specifications, the Models overview for performance comparisons, and the Claude Platform release notes for API updates.